**`Its source doesn't match its extraKnownMarketplaces entry in user or managed settings`**

Claude Code gives this reason after `is added but ignored` when a registered plugin marketplace differs from the declaration of the same name under the `extraKnownMarketplaces` setting. The marketplace, a catalog Claude Code installs plugins from, stops loading until the two agree. Either re-add the marketplace from the source the setting declares, or edit the declaration. The same mismatch makes `claude plugin marketplace add` refuse with a `Cannot add marketplace` error.